An organization can reach Claude Opus 5.6 (`claude-opus-5-6`) even if its Legacy ZDR terms, meaning zero data retention outside Enterprise Frontier Safeguards ZDR, exclude the model. It does so by splitting workloads across workspaces. Workloads that still need Legacy ZDR stay in one workspace, on a model with no retention requirement. Calls to Claude Opus 5.6 come from a different workspace with 30-day retention enabled. The split is needed because retention is a workspace-wide setting.